# Glossary: six names that entered the Claude Platform vocabulary in early 2026

**Advisor tool.** A beta feature launched on April 9, 2026 and enabled with the `advisor-tool-2026-03-01` beta header. A higher-intelligence advisor model offered strategic guidance mid-generation to a faster executor model. Most tokens were generated at executor-model rates, and long-horizon agentic workloads approached advisor-solo quality.

**`ant` CLI.** The command-line client for the Claude API, launched on April 8, 2026. It offered faster interaction with the API, native integration with Claude Code, and versioning of API resources in YAML files.

**Automatic caching.** A Messages API feature from February 19, 2026. Adding one `cache_control` field to the request body caused the last cacheable block to be cached, with the cache point advancing as a conversation lengthened and no manual breakpoint management needed.

**`bedrock-mantle`.** The label attached to the Claude in Amazon Bedrock endpoint at `/anthropic/v1/messages`, which brought the Messages API to Amazon Bedrock in research preview on April 7, 2026. It used the first-party Claude API's request shape and ran on AWS-managed infrastructure with zero operator access. The preview was available in `us-east-1`, and access was requested through an Anthropic account executive.

**Claude Managed Agents.** A fully managed agent harness, meaning the machinery for running Claude as an autonomous agent, launched in beta on April 8, 2026. It provided secure sandboxing, built-in tools and server-sent event streaming.

**Claude Mythos Preview.** Announced on April 7, 2026 as part of Project Glasswing, it was a gated research preview for defensive cybersecurity work. Access was invitation-only.